Half an hour in, the eval for a sailing-weather briefing tool went silent, well short of its last test case. Its author was using `/claude-api hillclimb`, the flow that repeatedly edits a Claude-powered app and re-scores it on a fixed eval, and the runner had been started as a background `Bash` call with no time limit set.

The missing limit is the likely cause. A background command launched with no `timeout` may be stopped after 30 minutes. The `Bash` call needs `run_in_background: true` together with a `timeout` long enough to cover the whole run. The value is in milliseconds and is normally at most 7200000, which is two hours. A briefing eval that needs about 50 minutes should therefore get a `timeout` above 3000000. If a run still reaches its limit, launching the same command again resumes it, because resume is idempotent.